**So I've got a Claude-based ticket classifier running and the outputs look fine when I eyeball them. How do I properly check whether it's any good?**

Run it against test data with known labels. The Claude Cookbook guide "Classification with Claude" (published May 19, 2024) treats testing and evaluation as its own step, which works like this:

1. Iterate over the test queries.
2. Classify each query with the classification function.
3. Compare the predicted category with the expected category.

Analyzing those results does two jobs: it measures how effective the system is, and it identifies areas for improvement. In the guide's Python example with `claude-haiku-5-5`, the test set is 68 labeled insurance support tickets, kept in a separate file from the 68 training examples used for retrieval.